A woman who runs a small ceramics studio has a hard drive full of phone clips of her kiln openings, a folder of product photos and a logo file. She wants promotional video and a few stills, but she does not want generic stock imagery that looks nothing like her mugs.

Runway Creative fits that need. It is an AI platform for generating and editing video, images and audio, and it works from the user's own footage, product shots and brand assets. Her clips, photos and logo can be the raw material for what it makes. Runway's listing on the Claude Marketplace describes it as a creative AI platform powered by Claude and says it is used by more than 65 million creators. Because the platform covers generating and editing across all three media types, she could work on video, images and audio in one place.